**Q: After a new release of my slash command, I should keep the previous version's docs around instead of deleting them, correct?**

Correct. "Archive old docs", so that old versions stay accessible, is one of five documentation maintenance practices in the command-development skill of Anthropic's plugin-dev plugin for Claude Code. The remaining four are these:

- **Version everything**, to track what changed when.
- **Deprecate gracefully**, by warning users before removing features.
- **Provide migration guides**, to help users upgrade.
- **Review regularly**, to ensure the docs match reality.

The skill's sample changelog comment illustrates several of them, with dated version entries, migration notes and deprecation warnings.